**Q: Am I right that if my pull request to the Anthropic SDK for Java adds a public option and I forget to mention it in the description, a reviewer is supposed to flag it?**

Yes. The review instructions in REVIEW.md of anthropics/anthropic-sdk-java tell reviewers to report as Important "a new public name, parameter or option that the PR description does not list." That covers a new public name of any kind, a new parameter and a new option, so each one belongs in the description. The same list includes any violation of the repository's `CLAUDE.md` file, and a reviewer who reports such a violation is told to quote the rule that was broken. Both items are reported as Important, along with functional bugs.